Twenty records per page is what the Claude Code Analytics API returns when a request says nothing about page size. A client that wants bigger pages can ask for as many as 1000 through the optional integer parameter `limit`. Moving on to later results works through a token: take the opaque string found in the prior response's `next_page` field and send it back as the optional `page` parameter, as shown here.

```bash
curl "https://api.anthropic.com/v1/organizations/usage_report/claude_code?\
starting_at=2025-09-08&\
page=page_MjAyNS0wNS0xNFQwMDowMDowMFo=" \
  -H "anthropic-version: 2026-10-21" \
  -H "x-api-key: $ANTHROPIC_ADMIN_KEY"
```